**Group, assignment, and trust settings behind a failed sign-in**

An Entra ID account left out of the assigned group, an account missing from an enterprise application that requires assignment, or a misconfigured OIDC trust or OAuth client: these are the items an admin verifies when the Claude for M365 add-ins call Amazon Bedrock, Vertex AI, or Microsoft Foundry directly and authentication fails. Each one should be checked, and the assignment check matters only where the application requires it. The error that prompts this review is 401 Unauthorized.